`path` is the required argument that locates an `anthropic_beta_bedrock_memory` resource of the Anthropic Terraform provider inside its memory store, for example `/projects/foo/notes.md`. Paths are case-sensitive. A path starts with `/` and has 1 to 20 segments, and no segment can be empty, `.` or `..`. It must be in Unicode Normalization Form C and at most 1,024 bytes long. Control characters, format characters and the line and paragraph separators U+2028 and U+2029 are not allowed.